A lower price per token doesn't tell you how many tokens a request will use. Claude Opus 5.6 is cheaper per token than Claude Opus 4.1, 4.5 and 4.6, yet identical text can consume more tokens on it. A team migrating Messages API code from one of those three models should therefore revise token limits and estimates to allow for higher token counts. The step isn't listed for Claude Opus 4.7 and later Opus models or for the Sonnet starting models.